`scripts/queue_runner.mjs` handles the translation queue in Step 3 of the Claude Code Migration Kit. The queue is mechanical: it consists of every manifest entry that has no output file on disk yet. The manifest is `migration/manifest.tsv`, and it is an output of Step 1 rather than Step 3. Prompt 01's closing action generates it from the order of the dependency map, using `scripts/make_manifest.py`.